**Q: How do I get to review my changes before the StockPilot submission goes out, and what happens if nothing shows up as changed?**

Step 2 of the submit-solution skill, an instruction file for Claude in the GitHub repository anthropics/cwc-workshops, covers this review. Claude is told to show you the diff of the starter agent against `main`:

```bash
git diff main -- agent-decomposition/agents/starter/agent.py
```

It then briefly walks through three things in that diff: which tools you dropped, which skills you enabled and which subagent approach you wired. An empty diff means you have not edited the starter agent. In that case the skill tells Claude to ask whether you worked in a different file.